**Where to find the MCP Tasks specification**

Someone implementing asynchronous, long-running operations over the Model Context Protocol (MCP) may need the complete rules of the Tasks extension, which lets servers answer with a task handle that clients poll. Both the full specification and the documentation for that extension live on GitHub, under the `modelcontextprotocol` name, in a repository called `ext-tasks`. The URL is https://github.com/modelcontextprotocol/ext-tasks.